**`GetAlerts` with no alerts (C# MCP weather server)**

`GetAlerts` is one of two tools in the C# weather server of the Model Context Protocol (MCP) "Build an MCP server" tutorial, docs version 2026-07-28. A tool is a function that the LLM can call with user approval. This one takes a US state code, queries the National Weather Service API and enumerates the response's `features` array. If the array has no elements, it returns a fixed sentence.

```csharp
var alerts = jsonElement.GetProperty("features").EnumerateArray();

if (!alerts.Any())
{
    return "No active alerts for this state.";
}
```

Here `jsonElement` is the root element of the parsed response.